OAuth access tokens that belong to customers are treated, in Linked billing (beta on the Claude API), as the app's operator service account, the non-human account that is allowed to bill linked customers. The reach of such a token is narrow: a request sent with it can bill the customer who owns the token and no other customer. Developers can rely on this to use a separate credential for each customer.